Excluded files are files that Claude Code PR attribution skips because their name or path looks auto-generated. PR attribution matches merged pull requests to Claude Code sessions for contribution metrics, a public beta on Claude for Teams and Claude for Enterprise plans. Examples of excluded files:

- Lock files: package-lock.json, yarn.lock, Cargo.lock, and similar
- Generated code: Protobuf outputs, build artifacts, minified files
- Build directories: dist/, build/, node_modules/, target/
- Test fixtures: snapshots, cassettes, mock data